Amara supports three teams that use Claude Code on Google Cloud's Agent Platform, one each on Fable, Opus and Sonnet. She gave all three `ANTHROPIC_DEFAULT_OPUS_MODEL` so that requests flagged by a safety classifier would re-run on another model, and she needs to know what remains.

Automatic model fallback on Agent Platform, Amazon Bedrock, and Microsoft Foundry requires that variable plus a step for the session's model:

- **Fable models**: set `ANTHROPIC_DEFAULT_FABLE_MODEL` to the Fable model ID.
- **Opus 5 or later**: start the session with the full model ID, and put a different Opus model's ID in `ANTHROPIC_DEFAULT_OPUS_MODEL`.
- **Sonnet 5.5 or later**: start the session with the full model ID, and set `ANTHROPIC_DEFAULT_SONNET_MODEL` to another Sonnet model's ID for flagged requests to re-run on.

Each fallback model she picks needs a context window at least as large as the session's.